Vibe.co, a self-serve streaming TV platform, can be connected to Claude so that an advertiser plans, launches and optimizes TV campaigns through conversation. Its Claude marketplace listing compares this to asking a colleague for help. The listing also makes a claim about what has changed: "TV advertising used to take a big budget and weeks of back-and-forth. With Vibe.co and Claude, it takes a conversation."